Users of a slide-deck maker watch a spinner while Claude fills in a large tool call with every slide's text. The developer wants the tool input to appear piece by piece, and the app is deployed on Claude Models on Google Cloud (Anthropic managed).

Fine-grained tool streaming is the feature for this, and it is supported on this platform, with generally available status rather than beta. The field associated with it is `eager_input_streaming`.

One caveat applies on the Anthropic-managed platform: if `eager_input_streaming` returns a 400, leave the field off. A practical way to handle it is to keep the field behind a single switch in the app's request-building code, try it in staging, and turn it off if the 400 appears, so the slide-making requests go out without it.